**Q: Can I make Claude ask me first before it messages a Claude Code session that isn't on this computer?**

Yes. Set `isolatePeerMachines` in Claude Code, and Claude's cross-session messages need your approval before they go beyond the current machine. Cross-session messaging is the feature through which Claude in one of your Claude Code sessions sends text to another session using the `SendMessage` tool. Claude can decide to send such a message without being asked, and its targets can include your sessions on other machines and your cloud sessions, both reached through Anthropic servers. `isolatePeerMachines` puts your approval in front of the messages that would leave this machine.